**Reaching a Green, Yellow or Red light on a project**

An overall Green, Yellow or Red light for a research project sits in a summary beside the total count of assumptions, the number scored 4-5, the number of those high risks that read out late (>18 months) and the critical path, which is the chain of dependent assumptions. Above the summary is a table recording whether each assumption is Bio (biological reality) or Tech (technical capability), a score from 1 (very likely) to 5 (very unlikely), months to test and a rationale. Anthropic's Bio-Research plugin places all this on the first page of its risk assessment skill's Risk Assessment Document.